Drone shots of wheat fields go into a crop-scouting app's Claude tests. Before building a report, the developer has been hand-encoding every picture into text and wonders whether that step is needed. For small files it is not. In Claude Platform's hillclimb eval report (state schema v2), an `Attachment`'s `ref` takes three forms: a path relative to the flow root, a `data:` URI, or a URL.

Size decides what happens to a path. Files under 2 MB are inlined as `data:` at build time, and larger ones become a download chip.

```json
[
  { "kind": "image", "ref": "inputs/field-preview.jpg" },
  { "kind": "image", "ref": "inputs/field-full.jpg" }
]
```

If the preview is 600 KB and the full shot is 9 MB, the first is embedded and the second is offered as a chip. Shrinking a picture below 2 MB gets it inlined.